**Server instances can be created more than once over stdio (TypeScript MCP SDK)**

A TypeScript Model Context Protocol (MCP) server on stdio may be instantiated several times. One instance is created to answer a `server/discover` probe and is thrown away when the client turns out to use the older `initialize` handshake instead. Because `serveStdio` asks for an instance each time it needs one, the function given to it has to run `new McpServer({ name: "weather", version: "1.0.0" })` afresh on every call and register the tools on that object. In the weather example, this factory is named `buildServer()`.